# Migration Log: Two Engineers Move `ant` to Claude Platform on AWS

Dana and Idris used Anthropic's `ant` CLI with other credentials and switched to Claude Platform on AWS. Both confirmed that they had `ant` 1.42.0 or later, and noted that `ant apply` needs a still newer version on AWS. Neither ran `ant auth login`, which plays no part there.

**Shared first step: clearing the way.** Several credentials rank above the AWS settings. Dana had `ANTHROPIC_API_KEY` exported, and Idris had Google Cloud variables left from an experiment. Both ran:

```sh
unset ANTHROPIC_API_KEY ANTHROPIC_AUTH_TOKEN ANTHROPIC_PROFILE
unset ANTHROPIC_GOOGLE_CLOUD_PROJECT ANTHROPIC_GOOGLE_CLOUD_WORKSPACE_ID ANTHROPIC_GOOGLE_CLOUD_LOCATION
```

They also checked that no Workload Identity Federation variables were set and dropped `--profile` from their commands, because those outrank AWS as well.

**Dana signs with AWS credentials.** She already had an AWS profile:

```sh
export AWS_PROFILE=<aws-profile>
export AWS_REGION=<region>
export ANTHROPIC_AWS_WORKSPACE_ID=<workspace-id>
ant models list
```

Her commands, including `ant apply`, go to the AWS gateway with a SigV4 signature. The signing credentials are whatever the AWS default credential chain finds, so SSO, environment keys or a role would serve too. The flags `--aws-region` and `--aws-workspace-id` can stand in for the region and workspace variables.

**Idris uses a key.** He generated an API key in the AWS Console and, alongside the same region and workspace ID, supplied it in place of SigV4 signing:

```sh
export ANTHROPIC_AWS_API_KEY=<key from the AWS Console>
```

Piping the key to `--aws-api-key-stdin` is the other way to pass it.

**Verification.** Each ran `ant auth status` and read the output to confirm that AWS was the active credential.